Refreshing a screen every ten minutes has become Oliver's routine. He teaches high school chemistry, gave Claude Cowork a batch of worksheets to draft before class, and keeps walking back to his laptop to see whether it is done or stuck waiting on a question.

He can stop checking. When Claude finishes a Cowork task or needs his input, he gets a notification on his phone. With Cowork in the cloud, the work runs on Anthropic's servers and the session follows his Claude account, so after the notification he can open that same session in Claude for iOS or Android to answer the question or collect the worksheets. Cowork on mobile is available on Pro, Max, Ultra and Team plans (in beta on Team), and on Enterprise plans when an owner enables it.